An architecture firm has connected and reconnected its Claude account to a building-plan review app several times, and the app's developer saved only the first connection ID. He wants to see what connections exist on the firm's profile.

The status call in linked billing (Claude Platform OAuth, in beta) returns that list. In the `GET /v1/user_profiles/{id}` response, `oauth_connections.data` holds the profile's connections to the OAuth app, each being a record that ties the firm's Claude organization to the profile. It is available for any status: `connected`, `disconnected` or `not_connected`.

The list holds at most 100 connections, and `truncated` is set when it might be incomplete. His code should check `truncated` before concluding that a connection missing from the list doesn't exist.